Evaluation suites are a required submission from Agent Skill authors under recommended enterprise practice. Each Skill comes with its own suite of 3–5 representative queries. The queries need to include cases where Claude should trigger the Skill, cases where the Skill should not trigger, and ambiguous edge cases. A suite made only of queries that activate the Skill leaves two of the three categories uncovered.